Amazon Bedrock (bedrock-runtime) and Claude Models on Google Cloud (Google managed) share the same terms for Claude's PDF support. On each, the feature is available for all models through the Messages API. Both accept base64 sources only, so the PDF must be encoded as base64 data and included in the request.